A fitness-coaching app counts its Claude calls with a small hook registered on its PHP client. One evening the counter shows three requests for a single workout plan, although the app called `$client->messages->create()` just once.

The counter is middleware, code that the Anthropic PHP SDK runs around each HTTP request. Middleware sits inside the SDK's retry loop and executes once per HTTP attempt, so every retry triggers it again. By default the SDK retries certain errors, such as 429 and 5xx responses, up to two times, for three attempts in all. That matches the three counts.

The right place for the counter depends on what it measures. To count HTTP attempts, the developer keeps it in middleware. To count workout plans requested, he moves the increment next to the `create()` call, outside the retry loop.